**Reading a "name is already taken" row in the Claude Code `/plugin` Errors tab**

The row `Not loaded — the name "<name>" is already taken by a session-only plugin (--plugin-dir / --plugin-url), which takes precedence` reports a lost name conflict in a terminal session. If the winner is a plugin installed from a marketplace, the `Not loaded` row identifies that installed plugin instead. In both cases the plugin left out is a skills-directory plugin, stored in `~/.claude/skills/` or a project's `.claude/skills/`, which ranks below those two origins in Claude Code.